**`mkdir -p` and `test -w`: a writability check for Claude Code's install directories**

`mkdir -p` creates a directory that is missing, and `test -w` checks whether you can write to it. This Bash or Zsh loop applies both to the five directories that the Claude Code install uses on macOS and Linux, printing one `writable:` or `not writable:` line for each:

```bash
for dir in ~/.claude/downloads ~/.local/bin ~/.local/share/claude ~/.local/state/claude ~/.cache/claude; do
  mkdir -p "$dir" && test -w "$dir" && echo "writable: $dir" || echo "not writable: $dir"
done
```

A `not writable:` line means you should take ownership of all these directories before installing again.